Migration to a Claude Fable or Claude Mythos model (versions 5, 5.1, or 5.2) from a model before Claude Opus 4.7 calls for fresh token counts. Numbers measured on the older model should not be reused to estimate costs or to judge context window fit. Run the prompts through the token counting endpoint with the `model` ID you plan to use, as in this Python call:

```python
client = anthropic.Anthropic()

response = client.messages.count_tokens(
    model="claude-fable-5-2",
    messages=[{"role": "user", "content": "Hello, Claude"}],
)
print(response.json())
```